Posting review findings as a pull request comment stopped requiring a second cloud session in Claude Code on September 11, 2026. From version 2.1.269, the comment went up directly when the findings came in, and Claude Code printed the comment's link. The command and flag affected by this change are `/ultrareview --post`.